Autocomplete offered a handy-looking helper, so the author of a crop-advice service for orchard growers imported it from his Claude library. It was importable and it worked, though no guide or reference described it. He now wonders whether it is safe until the next major release.

It may not be. The Anthropic Python SDK (the `anthropic` package) generally follows SemVer, the major.minor.patch numbering convention, but it may release certain backward-incompatible changes as minor versions. One such category is changes to library internals that are technically public but not intended or documented for external use. A helper that Python lets him import can still belong to that category.

The sturdier choice is to build on documented parts of the SDK, such as the `Anthropic` client and `client.messages.create()`, and to look methods up in the Python API Reference. If he keeps the helper, he should retest after each minor upgrade.